Hiroshi manages build machines for several teams. He told everyone to add `--permission-prompts none` to their unattended Claude Code commands, but new scripts keep appearing without it, and those runs wait on approvals no one will give.

The flag lasts for a single run, which is why each forgotten script brings the problem back. The lasting equivalent is the Claude Code setting `permissions.denyInsteadOfPrompting`. With it set to `true`, calls that would wait on a permission prompt are denied in later runs as well, without anyone adding the flag to each `claude -p` command.

The setting goes in user settings or managed settings. Hiroshi can put it in managed settings as the administrator, while a developer who only wants this for their own runs can set it to `true` in their user settings.